`measuring.md` is the timing reference of the claude-api skill's `latency-optimize` workflow, found under `shared/latency-optimization/`. It covers four topics for timing a change to a Claude API application: what to log, percentiles, how to compare two versions, and the probe. The probe is the script `latency_probe.py`, which times one request shape without running the app, and the instructions for running it appear under the heading "The probe - timing one request shape". An agent turns to this reference once something is going to be timed.